**Worked example: repairing a chat backend that rewrites its prefix**

Suppose a chat backend on the Claude Messages API changes its `system` prompt on some turns and alters its `tools` list on others. Both habits matter under preserved thinking, the rule that a `thinking` block holds only while the system prompt, tools, and prior messages ahead of it (the prefix) are left as they were. The developer opens the repository in Claude Code, runs `/claude-api preserved-thinking-migration`, and lets the `claude-api` skill capture several multi-turn sessions and list the edits.

*Approval.* Before any request of its own goes out, the skill says what it will cost and waits for a yes. Its test requests and replays are genuine Messages API calls, charged at the model's normal rates. A replay asks for just a few output tokens, and it sets `tool_choice` to `none`, which means that none of the backend's tools run.

*Measure.* The captured sessions are replayed with `"drop_block"`. The result tells the developer which conversations lose `thinking` blocks, the turn where each loss happens, and the reason.

*Fix.* The skill replaces an edit with the matching pattern from the guide "Change tools or instructions without failing the prefix check" and measures again. It does the same for the next edit, with a new measurement after each one.

*Eval comparison.* This project happens to include an eval, so the skill adds one more analysis: scores and token usage with dropped `thinking` blocks, set beside the same figures without dropped blocks.